The `vsql-extension-builder` skill, from the VillageSQL Skills plugin in the Claude marketplace, has a PostgreSQL porting guide that a porting prompt activates. The listing's example concerns pg_trgm, a trigram extension:

```
/vsql-extension-builder Port the pg_trgm trigram extension from PostgreSQL to MySQL
```

Given this prompt, the skill activates the guide and walks through adapting the extension to MySQL.